Once the structured output of one skill becomes the declared input of another in the Claude for Manufacturing plugin, that join needs its shape defined, and the definition should be written before either skill is built. The contracts README in anthropics/claude-plugins-official explains the order by noting that defining a handoff after both sides are built means one of them is wrong. The artifact that holds the definition is a new handoff contract.